**The Trajectory Labs browser integration**

Trajectory Labs, PBC produced one browser integration and used it identically for Codex and Claude Code in the prompt injection evaluation Anthropic commissioned. It provides a set of MCP tools that form a thin wrapper around common Chrome APIs such as `navigate`. Safeguards built into first-party browser integrations, such as the Chrome extensions from OpenAI and Anthropic, were not tested. Anthropic therefore says the results should be viewed as a measurement of the underlying model rather than of the complete set of safeguards a given deployment might have.